One museum group licenses its exhibit guide chatbot to institutions that buy Claude through different vendors. The engineer keeps a single lookup table of how long a prompt must be before Claude can reuse it, and wants to know where that table is valid.

Those numbers are the per-model minimums for Claude prompt caching, for example 512 tokens on Claude Opus 5.6 and 4,096 on Claude Haiku 4.5. They apply wherever the model is available on four platforms: the Claude API, Claude Platform on AWS, Claude Models on Google Cloud (Google managed) and Claude in Microsoft Foundry. One table serves all four.

Amazon Bedrock (`bedrock-mantle`) is different because AWS operates it. For its minimums, its failure behavior and its usage field names, the engineer should follow the [Bedrock prompt caching documentation](https://docs.aws.amazon.com/bedrock/latest/userguide/prompt-caching.html). Claude Platform on AWS and Amazon Bedrock therefore need separate handling.